**How to prepare an Agent Skill for enterprise approval on Claude Platform**

These steps take an Agent Skill (a directory with a `SKILL.md` file and optional bundled files) from draft to production approval. They are written for Skill authors working under an enterprise review process.

1. **Write the evaluation suite.** An evaluation suite is a small set of test queries. Submit 3–5 representative queries for each Skill. Include cases where the Skill should trigger, cases where it should not, and ambiguous edge cases.

2. **Run it on every model your organization uses.** A Skill's effectiveness varies by model, so test across the Haiku, Sonnet and Opus models that your organization runs.

3. **Hand the Skill to a different person for review.** Approval requires both the evaluation suite and a security review based on the review checklist, which includes reading all directory content, running scripts in a sandbox and checking for hardcoded credentials. Separation of duties applies: authors should not review their own Skills.

4. **Test alone, then in company.** Evaluate the Skill in isolation, and then alongside existing Skills, which is called coexistence testing. Before production approval, verify triggering accuracy, output quality and the absence of regressions across the active Skill set.

5. **Deploy and record it.** Upload the approved Skill through the Skills API (`/v1/skills`) for workspace-wide access. Add an entry to your internal registry that states the Skill's purpose, owner and version.